A travel comparison assistant needs Claude to check a flight on one airline's site, open a second airline beside it, flip between the two, and tidy up afterward. The developer had started writing custom tools for juggling windows.

The browser use tool on the Claude API already covers this. It is a client toolset, declared as `browser_toolset_20260801`, whose individual operations are called members and run in the application's own browser. Four members manage tabs:

| Member | Input | Effect |
| --- | --- | --- |
| `new_tab` | none | Opens a tab and makes it active |
| `list_tabs` | none | Reports the tab inventory |
| `switch_tab` | `tab_id` (required) | Makes that tab active |
| `close_tab` | `tab_id` (required) | Closes that tab |

All four are enabled by default. The travel app's executor, the code that carries out Claude's calls, implements each one against its browser automation.